**We're reading our bucket through the `anthropic_beta_external_storage` data source in Terraform, and I noticed a `healthy` flag. I was planning to wire an alert to it so we hear about it when the bucket breaks. That should work, right?**

No, that flag isn't suitable for monitoring. In the Anthropic Terraform provider's `anthropic_beta_external_storage` data source, `healthy` is a read-only Boolean found under `status.active`, `status.available` and `status.draining`. It says only whether the bucket passed its latest recorded check. The value can stay `true` after the bucket stops working, so an alert built on it could stay quiet while the bucket is broken. Read it as the result of the last recorded check, whose time appears next to it in `last_checked_at`.